When CI publishes a Claude Code plugin as a `.zip` and you want to run that build in a single session, Claude Code can download it as it starts. Use this only for archives that are yours or that you trust. The flag is `--plugin-url`, given when launching `claude` from the shell:

```bash
claude --plugin-url https://example.com/my-first-plugin.zip
```

Several archives work too, either with the flag repeated or with all URLs inside one quoted argument, separated by spaces.